Printing only the text blocks of a lengthy, finished Claude reply is a two-part job in the Anthropic Python SDK. The second part walks through the reply's `content` list and reads `block.text` where `block.type` equals `"text"`. The first part obtains that reply: a streamed Messages API request to `claude-opus-5-6` with `max_tokens=128000`, gathered into one `Message` by `stream.get_final_message()`.

```python
client = anthropic.Anthropic()

with client.messages.stream(
    max_tokens=128000,
    messages=[{"role": "user", "content": "Write a detailed analysis..."}],
    model="claude-opus-5-6",
) as stream:
    message = stream.get_final_message()

for block in message.content:
    if block.type == "text":
        print(block.text)
```